**Worked forecast: on which day does a Build-tier organization run out of Claude API budget?**

A support-automation team spends a steady $40 USD per day on the Claude API during August 2026. Its organization sits on the Build usage tier, which it reached automatically: tiers are assigned from usage history and account standing, and an organization can rise as it keeps using the API.

**Step 1: find the cap.** Each calendar month, spending is capped by tier. Build allows $1,000 USD, compared with $500 USD for Start and $200,000 USD for Scale.

**Step 2: divide.** $1,000 ÷ $40 per day gives 25 days, so the cap is reached at about the end of August 25. The same workload on Start would last 12.5 days.

**Step 3: measure the gap.** Once the cap is reached, API usage pauses until 00:00 UTC on the first day of the following month, here September 1. The team would lose roughly six days, during which requests return HTTP 429.

**Step 4: choose a response.** The team can cut daily spend to about $32 so that $1,000 covers 31 days, or it can request a higher limit. A move to a higher tier restores access even after a pause has begun.

This arithmetic is unnecessary for an organization that is truly on the Custom tier, which has no monthly spend cap and arranges limits with its account team. It remains necessary on Claude Platform on AWS and Claude Models on Google Cloud (Anthropic managed). The Claude Console labels every organization there **Custom tier**, yet the caps apply, although spend may be counted and caps raised in a different way.